**Go developer here, using adaptive thinking on Claude Sonnet 5.5. Which setting fills in the text of the notes it writes between tool calls?**

You need a field, a beta header, and a rendering change. In the `thinking` settings, set `display` to `"updates"`. The Go SDK names that field `Display`, as does C#, and Ruby calls it `display_`. Then send the beta in the `anthropic-beta` header:

```text
anthropic-beta: thinking-display-updates-2026-08-18
```

Finally, have your client render each `thinking` block that has text. What users see is a summary of each progress note Claude Sonnet 5.5 wrote about its findings and next steps.

These steps are for adaptive thinking only. With `thinking` type `between_tools`, sending `display` returns a 400 error.